An organization's settings hooks in Claude Code should receive the input that the engine produced and have their answer hold, without a person's installed plugin intervening. To get that result, the events matching `classic.*` are sent onward past the user tier, the part of the hook chain that holds those installed plugins. The built-in plugin that does this from the outermost position in the chain is sec-default.